**Where a failed self-hosted session's debug log is**

An operator looking for the debug log of a failed session on a Claude Code self-hosted runner should check the runner host. Version 2.1.319, released November 6, 2026, ended the practice of uploading that log when a session finished. There is one exception to the log staying on the host, which is a runner that has `--remove-session-state` set.